**I'm used to `max_tokens` from the raw Claude API. Same spelling for the tool runner in the PHP SDK? And which classes identify the blocks that come back?**

PHP spells it `maxTokens`. The beta `toolRunner` call takes the named arguments `maxTokens`, `messages`, `model` and `tools`, with model constants coming from `Anthropic\Messages\Model`. Each message's `content` holds blocks: `Anthropic\Beta\Messages\BetaTextBlock` carries text, and `BetaToolUseBlock`, from the same namespace, gives the name of the tool Claude called.

```php
$runner = $client->beta->messages->toolRunner(
    maxTokens: 1024,
    messages: [['role' => 'user', 'content' => "What's 19 + 23?"]],
    model: Model::CLAUDE_OPUS_5_6,
    tools: [$calculateSum],
);

foreach ($runner as $message) {
    foreach ($message->content as $block) {
        if ($block instanceof BetaTextBlock) {
            echo $block->text, "\n";
        } elseif ($block instanceof BetaToolUseBlock) {
            echo "Called {$block->name}\n";
        }
    }
}
```

`$calculateSum` is a `BetaRunnableTool` defined beforehand.